A support engineer named Tomasz uses Claude Code in the Code tab of Claude Desktop on a Windows PC. A colleague with a MacBook sent him a cheat sheet full of Cmd keys, which his keyboard doesn't have.

Three substitutions turn the macOS shortcuts into their Windows and Linux versions:

- **Cmd+Option** becomes **Alt**.
- **Cmd+Ctrl** becomes **Ctrl+Alt**.
- **Cmd** alone becomes **Ctrl**.

With these rules, Cmd+N for a new session is Ctrl+N for Tomasz. Cmd+Ctrl+W, which takes the focused session out of split view, is Ctrl+Alt+W. Cmd+Option+1, which selects an environment on the new session screen in the current layout, is Alt+1. Any shortcut that starts with `Ctrl`, such as Ctrl+O for cycling view modes, is identical on every platform, so he leaves those lines unchanged.